**Q: How does the morning-plant-pulse dashboard handle safety items? And what happens to a record when nobody knows its safety status?**

Safety comes first on the Today panel of the Operations Command Center, the dashboard from the morning-plant-pulse skill in Claude for Manufacturing. The compute engine's `safety:` lines (see `lockout` in `compute-engine.md`) lead, followed by any safety-flagged diagnosis records. These sit above everything else on the panel, even the freshness banner.

Next, when there are any, comes a group titled "Blocked — safety status unknown." Each record in it is held out of both downtime rankings (by minutes and by frequency), out of the totals and out of the pricing. The panel lists every such record with its asset, its start time and the reason it was held.